**Worked example: updating an event registration form with Form Creator**

An organizer has a registration form in Jotform and wants to revise it, send it out and read the entries. Form Creator, a plugin listed in the Claude marketplace, creates Jotform forms and graded quizzes from a description or a file, and it also handles forms that already exist. The steps below follow what its listing says it can do.

1. **Connect the account.** The organizer connects their Jotform account. The plugin works with the forms that the organizer can access.

2. **Locate and look at the form.** The listing says that the plugin can find an existing form and preview it, so the organizer asks for the registration form and checks its current state.

3. **Make the changes.** The organizer wants one question reworded, one field removed and a notification changed. All three fall under edit-form, the plugin's skill for changing an existing form. It covers adding, removing or rewording questions and fields, along with changes to conditions, design, settings or notifications. The changes can also come from an uploaded file.

4. **Distribute it.** The organizer asks for a share link or for embed code, both of which the listing names as things the plugin can get.

5. **Read the entries.** Once registrations arrive, the organizer wants to see them one by one. The list-submissions skill is meant for that case. It shows the responses a form received, for example the latest entries or those from a date range.